**How do I tell that a confirmation on the session stream and one on a subagent's stream are really the same reply? I'm using PHP.**

Compare `type` together with `tool_use_id`, which the PHP SDK calls `toolUseID`. In Claude Managed Agents (beta), one response to a subagent's tool call can be visible twice: on the primary thread (the session-level stream) and on the subagent's own thread. The two copies can have different `id` values, so `id` is the wrong key for matching.

For a `user.custom_tool_result`, pair `type` with `custom_tool_use_id` instead (`customToolUseID` in PHP). If you switch languages, the confirmation field is `toolUseId` in Java and `ToolUseID` in C# and Go.